**New to this: what do I look for in the response to see that the advisor was actually consulted?**

Look for a pair of blocks in the assistant's `content`. With the Claude Messages API advisor tool (beta, header `advisor-tool-2026-03-01`), a successful consultation adds a `server_tool_use` block first and an `advisor_tool_result` block after it. The first has an `id`, the name `"advisor"` and an empty `input`. The second points back to that `id` through `tool_use_id` and holds the advice in `content`. With Claude Opus 4.8 as the advisor model, the advice is plaintext:

```json
[
  {"type": "server_tool_use", "id": "srvtoolu_abc123", "name": "advisor", "input": {}},
  {
    "type": "advisor_tool_result",
    "tool_use_id": "srvtoolu_abc123",
    "content": {"type": "advisor_result", "text": "Close the input channel first, then wait on a WaitGroup."}
  }
]
```

Text blocks from the executor, your request's main model, can appear before and after the pair.